An engineer copies a working streaming snippet from a personal project into a scheduling assistant at work. In the personal project it showed short progress lines while Claude reasoned. Under the employer's Claude API organization, which is HIPAA-enabled, every call returns a 400 error.

The snippet uses thinking titles, a beta Messages API feature that streams status lines during thinking. Titles (`/v1/messages` with `display: "titles"`) are not eligible for HIPAA. Any request from a HIPAA-enabled organization that sends the `thinking-display-titles-2026-12-01` beta header gets a 400 error.

Since sending the header triggers the rejection, changing the display value alone doesn't fix it. The engineer has to make two edits: remove the header, which in the Python SDK means taking that string out of `betas`, and set `thinking.display` to something other than `"titles"`. Titles being eligible for zero data retention doesn't change this.